Building modular AI applications is the purpose that Claude Academy's "Claude on Google Cloud" course gives for MCP. Defining custom tools and resources, creating prompt templates, implementing both servers and clients for MCP, and managing the integration lifecycle in full are the skills taught. Learners should bring a Claude API key, since the related project makes direct Claude API calls. The section is named "Model Context Protocol".